**I've got the new quarter's figures, but sometimes it's a spreadsheet and sometimes I just have them in my head. Does it matter how I hand them to deck-refresh?**

It matters for how much Claude has to confirm. In Phase 1, the deck-refresh skill from Anthropic's pitch-agent plugin has Claude ask, through `ask_user_question`, how the numbers are arriving. A pasted old-to-new mapping, such as "revenue $485M → $512M", is the clearest case. With an uploaded Excel file, Claude reads it and confirms which column is which before trusting it. If you supply only new values, Claude works out what each one replaces and must confirm that mapping with you before touching anything. The skill calls a figure mapped to revenue when you meant gross profit "a quiet disaster".